Claude Code subagents were the inspiration for the architecture of Ambral's product, according to the company's CTO, Jack Stettner. He told Anthropic in its November 2025 article on YC startups: "I think how well Claude Code subagents were doing and helping me do development is what inspired me to basically want to take those same sub-agents and use it for the research engine in the product itself." Ambral builds AI-powered account management, and Stettner is its sole engineer.